Since last quarter, the data team at Dele's company has been using an Anthropic workspace that no infrastructure code describes. Dele, who runs operations, wants Terraform to manage that same workspace instead of creating a second one.

The Anthropic Terraform provider supports importing an existing workspace into the `anthropic_beta_workspace` resource, the workspace type that carries arguments still in beta. The import uses the workspace ID. Dele writes a resource block, where `name` is the required argument:

```terraform
resource "anthropic_beta_workspace" "example_beta_workspace" {
  name = "Workspace Name"
}
```

Then he runs `terraform import` with the resource address and the ID:

```shell
terraform import anthropic_beta_workspace.example_beta_workspace '<workspace_id>'
```

Because `anthropic_workspace` manages the same workspace, a workspace should be managed with one of the two types, not both. Had it been under `anthropic_workspace` on a Terraform version before 1.7, Dele would also run `terraform state rm` on the old address.